**Q: I'm new to the Anthropic Terraform provider. I assumed that I could fetch an agent credentials vault by its friendly name. Is that how `anthropic_beta_vault` works?**

No, the lookup goes by identifier. The `anthropic_beta_vault` data source retrieves a vault, meaning a store of credentials for use by agents during sessions, and it has exactly one required argument: `vault_id`, a String that holds the unique identifier of the vault to retrieve. The human-readable name, `display_name`, is a read-only attribute rather than an argument that you set.

```hcl
data "anthropic_beta_vault" "example" {
  vault_id = var.vault_id
}
```

Here `var.vault_id` is your own Terraform variable holding the identifier. The provider is in public beta, so its configuration may see breaking changes.